The buyer-list skill in the anthropics/financial-services Investment Banking plugin ranks potential acquirers in three tiers. Tier 1 holds 5-10 buyers with the highest strategic fit, proven acquirers with a clear rationale, and they are contacted first. Tier 2 holds 10-15 buyers whose fit is good but less obvious, and they are contacted in a second wave. Tier 3 holds 10-20 buyers that are possible but lower probability, contacted if the process needs broadening.